The schema documentation template in the `/explore-data` skill (data analyst plugin, Anthropic's knowledge-work-plugins repository) follows its header fields with four sections: Key Columns, Relationships, Known Issues and Common Query Patterns. An excerpt shows their shape:

```markdown
### Key Columns

| Column | Type | Description | Example Values | Notes |
|---|---|---|---|---|
| user_id | STRING | Unique user identifier | "usr_abc123" | FK to users.id |

### Relationships
- Joins to `users` on `user_id`
- Parent of `event_details` (1:many on event_id)

### Known Issues
- [List any known data quality issues]
- [Note any gotchas for analysts]

### Common Query Patterns
- [Typical use cases for this table]
```